**`Auto mode server` in `/status` when the classifier log line is missing**

`Auto mode server`, shown by `/status` at the Claude Code prompt, explains a debug log with no `classifier_request_started` line. The test behind it is a session started with `claude --permission-mode auto --debug-file classifier-debug.log` in which Claude runs `curl https://example.com`. `Enabled` means the server is set to review this session's calls. `Disabled` means the check hasn't tested your classifier model yet: make sure the permission mode is auto and no permission rule matches `curl`, then run the check again with the sandbox off.